**Building with the Claude API: how the course is laid out**

Claude Academy (academy.claude.com) hosts a course called "Building with the Claude API". Its modules run in this order: Accessing Claude with the API, Prompt evaluation, Prompt engineering techniques, Tool use with Claude, RAG and Agentic Search, Features of Claude, Model Context Protocol, Anthropic apps (Claude Code and computer use), Agents and workflows, and a Final assessment. RAG stands for Retrieval Augmented Generation.

Eight quizzes are spread through the course, with the Final Assessment counted as one of them. A completion badge is listed at the end of the course.

The opening module, "Accessing Claude with the API", starts with accessing the API, getting an API key and making a request. Lessons on multi-turn conversations, system prompts and temperature come next, and the teaching closes with response streaming and structured data. A quiz on accessing Claude with the API follows.

"Prompt evaluation" is the second module. It presents a typical eval (evaluation) workflow, then generating test datasets and running the eval. Two grading lessons complete it: model-based grading and code-based grading. The quiz on prompt evaluation comes right after the code-based grading lesson, is listed at 5 minutes and is quiz 2 of the 8. The lesson after that quiz is "Prompt engineering", so learners who follow the listed order meet evaluation before they meet prompt-writing techniques.